**Decision guide: does the Clarity AI plugin for Claude fit the job?**

The Claude marketplace lists a plugin called Clarity AI. It has one stated purpose: simulating how investment funds may be classified under SFDR 2.0, the framework that the European Commission has proposed. Users make that assessment without leaving Claude. Three questions help in judging whether it suits a piece of work.

**1. Who will be using it?** Clarity AI's listing calls the plugin ideal for three groups: ESG analysts, portfolio managers and compliance teams. In each case it has in mind people who are preparing for the regulatory transition before final rules are published.

**2. Is a simulated answer enough?** The plugin's results are simulated Article classifications. They rest on Clarity AI's regulatory disclosure data together with its proprietary modelling of the Commission's November 2025 proposal. Work that asks how a fund may be classified under that proposal matches what the plugin offers. Work that needs a classification under final SFDR 2.0 rules does not, since the plugin models the proposal.

**3. Can the work allow for a changing tool?** Clarity AI writes of the plugin: "This is a live tool that will evolve as we learn more from ongoing EU discussions and guidance." A team that adopts it should expect the tool to develop as Clarity AI learns more from those discussions and that guidance.